To keep a conversation going after changing or removing the Claude API's beta advisor tool, have the API discard the thinking blocks that the change invalidated. Otherwise an executor model that runs the prefix check can answer with a 400 error. Applying the fix once is not enough: it belongs on the request with the altered `tools` and on all requests after it in that conversation. Send the `thinking-binding-controls-2026-08-01` beta header, since the control is in beta, and set `thinking.block_binding.prefix_mismatch_behavior` to `"drop_block"`.